**Remote Control pushes pause while you type**

Mobile push notifications in Claude Code Remote Control are alerts that Claude can send to your phone when a long-running task finishes or when it needs a decision from you. They have a built-in exception: while you type in the connected terminal, Claude Code skips them. The connected terminal is the one on your machine running the local session that Remote Control links to the Claude app.